**Decision guide: self-serve or sales-assisted Claude Enterprise?**

The Claude Enterprise plan can be bought online (self-serve) or through Anthropic's Sales team (sales-assisted). Work through these questions to pick a route.

**How many seats do you need?** Sales-assisted plans require at least 50 seats. Self-serve plans, purchased at claude.ai/create/enterprise, require at least 20.

**Which currency will you pay in?** Self-serve accepts USD only. Sales-assisted plans support multiple currencies, so an organization paying in anything other than USD should contact Sales.

**Do you need invoicing?** Invoicing is a payment method on sales-assisted plans, next to credit card and ACH bank transfer. The self-serve options are a card or ACH. One limit applies on the sales-assisted side: once an invoice reaches $50,000 or more, it can be paid only by bank transfer, either ACH or wire.

**Do you want dedicated customer success management?** That is the third reason, after invoicing and non-USD payment, to set up the plan with the Sales team instead of buying online.

Two questions do not affect the choice. Features and seat pricing are the same on either route, so neither offers a cheaper seat or an extra capability. HIPAA-readiness, including a BAA (business associate agreement) for eligible organizations, is likewise available whichever way the plan is purchased.

| Your situation | Route |
| --- | --- |
| 20 to 49 seats, paying in USD | Self-serve meets the minimum |
| 50 or more seats, invoicing required | Sales-assisted |
| 50 or more seats, non-USD currency | Sales-assisted |